**What Remove Slack Channel deletes**

The Claude API's beta Remove Slack Channel endpoint, `DELETE /v1/organizations/claude_tag/slack_channels/{id}`, deletes a channel's Claude Tag data in two stages.

- At once: the channel's stored settings and its Bundle Targets.
- Afterward, in the background: the channel's sessions and their transcripts, its memory, its routines and the artifacts published from it.

Nothing from either stage can be restored.